**Examples in a prompt to Claude**

Examples included in a prompt to Claude serve three purposes, according to a reference answer in the evaluation set of the Claude Cookbook's Retrieval Augmented Generation guide, published July 2, 2024, with a recorded run on Claude 3 Haiku and Claude 3.5 Sonnet. They reduce misinterpretation of the instructions. They enforce a consistent structure and style. Finally, they guide Claude toward the output that the prompt's author wants.